**`401` and `403` in the Plugins API**

`401` from the Claude Enterprise Plugins API means that the `x-api-key` header is missing or that the key is not recognized. `403` means that the key is missing the required scope. It is also returned when the request uploads to, changes the served version of, or sets the default for a member's plugin or personal marketplace. Deleting a member's plugin is allowed.